**Decision Guide: Handling Gaps in S&P Global Tear-Sheet Data**

The tear-sheet skill of the S&P Global plugin in anthropics/financial-services retrieves S&P Capital IQ data to build company profiles. It tells Claude how to respond when the data is thin.

**Is the query plan not enough?** Each audience reference file contains a plan of 4-6 retrieval steps. Claude may go beyond it, because the skill regards the steps as starting points and ranks data completeness above minimizing calls.

**Did a tool call come back incomplete?** The next move is an alternative tool or a narrower query. If the company summary lacks segment detail, for instance, Claude tries the segments tool directly.

**Did the targeted retry fail as well?** Claude moves on and marks the data point "N/A" or "Not disclosed." Fabricating data is forbidden, and so is estimating a number from training knowledge.

**Are comparable companies missing from the request?** Comparables matter for Equity Research, IB/M&A and Corp Dev tear sheets. When the user supplied them, financials and multiples are queried explicitly for each one. When none were supplied, Claude relies on whatever peer data the tools return, or uses the competitors tool to identify peers from the company's sector.

**Is the company private?** Capital IQ includes private company data, so the queries stay the same, although sparser results are expected. Stock price, 52-week range, beta, stock performance, consensus estimates and trading comps are skipped. Emphasis shifts to business overview, relationships, ownership structure and any available financials, and the header prominently notes "Private Company".